**Q: AI Fluency for educators final quiz: how long, how many questions?**

Six questions, and Claude Academy lists the quiz at about 5 minutes. That figure is the listed time for the final course quiz alone, not for the AI Fluency for educators course as a whole. The 6 questions revisit the 4D Framework along with its use in course design, learning objectives, assessments and learning materials built with AI. A score of 80% or higher passes, so with only 6 questions each answer carries a noticeable share of the result.